Reading one organization user and changing one both target /v1/organizations/users/{user_id} in the Anthropic Go SDK's beta API, and the HTTP verb separates them. The read is a GET, made by `client.Beta.Organization.Users.Get`, whose arguments stop after the user ID. The change is a POST, made by `client.Beta.Organization.Users.Update`, which also expects an `anthropic.BetaOrganizationUserUpdateParams` value. Either call hands back a `*anthropic.BetaOrganizationUser` along with an `error`.

```go
// body is an anthropic.BetaOrganizationUserUpdateParams
user, err := client.Beta.Organization.Users.Get(ctx, userID)
updated, err := client.Beta.Organization.Users.Update(ctx, userID, body)
```